Every application, the director of an after-school tutoring program rewrites the same history of her organization from memory. She suspects much of the text already exists in earlier proposals and wants to know what is worth saving.

The grant-rfp-writer skill in Anthropic's Small Business plugin extracts reusable pieces from past submissions, whether they won or lost. Its list is specific:

- organizational background and history boilerplate
- program descriptions, by program
- staff bios
- past performance write-ups, by contract or grant
- logic models, theories of change and evaluation plans
- budget narratives and standard cost categories
- letters of support, and who provided them

The skill does this because it considers past applications and proposals the single most valuable input to every future draft. Her history paragraph falls under the first item, and her tutoring description under the second.